Accept, push back, or walk: an approver reading an escalated contract term is offered these three choices. Accepting is accompanied by a line on why it might be okay. Pushing back includes proposed counter-language and a line on how the counterparty will likely react. Walking away gets a line on whether that is realistic in the business context. The format comes from the draft message produced by the escalation-flagger skill in Anthropic's claude-for-legal commercial-legal plugin.